**Getting the speed option back on a locked-down network**

Noor, a mobile developer at a retailer, has been tethering to her phone to get quicker Claude Code replies. On the office network, `/fast` reports "Fast mode unavailable due to network connectivity issues".

Fast mode makes supported models up to 2.5x faster at a higher cost per token. The message means Claude Code's availability check for the Anthropic API failed. There are two fixes. Her network team can allowlist direct egress to `api.anthropic.com`, or she can set this variable:

```bash
export CLAUDE_CODE_SKIP_FAST_MODE_NETWORK_ERRORS=1
```

It treats a failed check as available, and it still honors a "disabled by your organization" response. Only the client-side check changes. If the API rejects a fast mode request because the organization has fast mode disabled, Claude Code retries that request at standard speed and turns fast mode off.